Top-level `cache_control`, passed when the SDK helper for a message thread is created, caches each turn. The setting is optional. Message threads are a beta feature of the Claude Messages API that stores a conversation briefly on the server, and they treat top-level `cache_control` as a fixed field: all requests of one thread need the same value, and a change returns a 400 `thread_fingerprint_mismatch`. In TypeScript (`@anthropic-ai/sdk` 1.2.0 or later) it looks like this:

```typescript
const thread = client.beta.messages.thread({
  model: "claude-opus-5-6",
  max_tokens: 16000,
  cache_control: { type: "ephemeral" },
});
```